The Android Reference Map of the Zoom plugin, a partner-built Claude plugin in Anthropic's knowledge-work-plugins repository, has a list headed "Key API Entry Pages". It names starting points into the captured API reference for the Zoom Meeting SDK on Android:

- `index.md`
- `annotated.md`
- `classes.md`
- `files.md`
- `hierarchy.md`
- `functions.md` and `functions_*`
- `functions_func_*`
- `functions_vars_*`

Five entries are single files, one pairs a file with a wildcard pattern, and the last two are patterns alone.